**Chat Reminder tag, Zoom Team Chat API**

Chat Reminder is a three-operation tag (operation group) in the Zoom Team Chat API. Creating and deleting a reminder share one path keyed by the message ID, with POST to create and DELETE to remove. Listing reminders has its own path, `/chat/reminder`. The Zoom plugin in anthropics/knowledge-work-plugins records the operations in `team-chat.md` as follows:

```
POST   /chat/messages/{messageId}/reminder  createReminderForMessage
DELETE /chat/messages/{messageId}/reminder  deleteReminderForMessage
GET    /chat/reminder                       listReminders
```